**New to Compose: how do I pause all the scheduled jobs in my restored database?**

*I'm restoring self-hosted Claude Managed Agents with Docker Compose, and only the `postgres` container is up. I don't want any scheduled deployment starting yet.*

Run this from the old Compose directory, which belongs to the release you're restoring to:

```bash
docker compose exec -T postgres sh -c 'psql -U "$POSTGRES_USER" -d "$POSTGRES_DB" \
    -c "UPDATE deployments SET paused = TRUE, next_run_at = NULL WHERE archived_at IS NULL AND NOT paused RETURNING id"'
```

Type `$POSTGRES_USER` and `$POSTGRES_DB` exactly as shown, since the container sets them. The command pauses every scheduled deployment that isn't archived or paused already and lists their IDs, so save what it prints. Do this after the database swap and before the server starts. It applies to backups taken on 0.20.0 or later.